An engineer at a rail operator, Dev, wants Claude to write a locating note for every passage of a maintenance manual before he indexes it for search. His plan was to include the whole manual with each passage, but the manual is too large to fit in a single prompt, and he is about to drop the idea.

He doesn't need to. Contextual retrieval, the technique from Claude Academy's "Claude with Amazon Bedrock" course in which Claude situates each chunk (passage) within its document, also works with a reduced set of context in place of the entire document. Dev can send a few chunks from the start of the manual plus the chunks immediately preceding the target. That gives Claude enough information to generate meaningful context without overwhelming the prompt. The situating prompt stays the same; only the text inside the `<document>` tags is shorter.